**Decision guide: which credentials does a Zoom meeting bot need?**

The Zoom plugin for Claude, found in Anthropic's knowledge-work-plugins repository, lists three Meeting SDK token types in its bot authentication reference. None is deprecated. These questions help decide what a given bot must carry.

**Is the bot joining through the Meeting SDK at all?** Then it needs a JWT (JSON Web Token) signature, which initializes and authenticates the SDK and is always required.

**Will it attend or host?** The signature's `role` field settles this. Use 0 to join as a participant (attendee). Use 1 to join as host, which is possible only for the meeting owner or someone with the host key.

**Does it need to authenticate as a Zoom user?** That is the job of the ZAK token (Zoom Access Key), and it is situational. The reference says a ZAK is required in three cases:

- The meeting has "Only Authenticated Users Can Join" enabled.
- The bot starts a meeting as host while the host is not present. Here the host's ZAK is the one to use.
- The bot's profile picture is changed to match a user.

A regular meeting join needs no ZAK.

**Whose ZAK satisfies the "Only Authenticated Users" setting?** Any Zoom account's. Believing that it must come from a meeting participant is, according to the reference, a common mistake. The advice is to create one service account for all bots, since there is no concurrency limit and a single service account can generate unlimited ZAK tokens.

**Is the meeting external?** The OBF (On-Behalf-Of) token joins external meetings with user attribution. It is not always required, but the reference marks it "required Feb 2026".